On `/v1/messages` and `/v1/chat/completions`, a customer's OAuth access token from Claude Platform Linked billing (beta) is sufficient to bill that customer. The token can bill only the one customer it was issued for, and the request needs no further billing marker. You can leave out the `anthropic-user-profile-id` header, and you can leave out `billing_policy` as well.